`event.Content`, `event.Name`, `event.StopReason.Type` and `event.Error.Message` each belong to a different Claude Managed Agents stream event in the Anthropic Go SDK (beta namespace), and each is read after the `AsAny()` type switch. `Content` holds the blocks of an agent message, whose text is in `block.Text`. `Name` is the tool on a tool use event. `StopReason.Type` sits on a session idle event, and `Error.Message` on a session error event.

```go
switch event := stream.Current().AsAny().(type) {
case anthropic.BetaManagedAgentsAgentMessageEvent:
    for _, block := range event.Content {
        fmt.Print(block.Text)
    }
case anthropic.BetaManagedAgentsAgentToolUseEvent:
    fmt.Println("tool:", event.Name)
case anthropic.BetaManagedAgentsSessionStatusIdleEvent:
    fmt.Println("idle:", event.StopReason.Type)
case anthropic.BetaManagedAgentsSessionErrorEvent:
    fmt.Println("error:", event.Error.Message)
}
```